**Once I've registered GitHub as an issuer with Anthropic, my runs are all allowed in, right? I assumed a valid GitHub signature was the whole check.**

The federation rule makes the access decision. In Workload Identity Federation, where a GitHub Actions run trades its GitHub identity token for a short-lived Anthropic access token, the rule is compared with the claims inside that identity token. It matches the `sub` claim, which encodes the repository and the trigger, and it can also match other claims such as `repository_owner` and `ref`. That matching determines which workflow runs can authenticate to the Claude API.

Write the rule so that it covers only the runs you intend to trust. If pushes to `main` are the only jobs that need Claude, match a subject such as `repo:your-org/your-repo:ref:refs/heads/main` along with `repository_owner` set to `your-org`.